**Q: I saved an effort level in Claude Code, but sometimes I launch the model by alias and sometimes with the `[1m]` ID. I figure I need duplicate entries for each spelling?**

A single entry handles all of them. Claude Code stores per-model values in the `modelSettings` key, and it writes each entry under the model's canonical name, such as `claude-opus-5-5` for Opus 5.5. It then matches other names for that model to the same entry:

- the model's alias
- date-suffixed IDs
- `[1m]` IDs
- provider-specific IDs that Claude Code recognizes

So an `effortLevel` saved under `claude-opus-5-5` is found whichever of those forms you use to select Opus 5.5. For provider-specific IDs, the matching covers only the ones Claude Code recognizes.